Hunting for invoice numbers is the part of chasing late payers that Priya, a freelance bookkeeper, dislikes most. Before running Anthropic's email-agent demo locally (from the anthropics/claude-agent-sdk-demos repository), she wonders whether she would have to type those details herself.

In the made-up example flow given by the demo's action-creator skill, the agent finds them. The user says "I need to follow up on the ACME invoice". The agent searches the emails and finds that Invoice #2024-001 is 15 days overdue. It then creates an action instance, a reusable action template filled with specific parameters, which appears as a button whose label describes the operation: "Send payment reminder to ACME Corp for Invoice #2024-001". After the user clicks, the action executes, sends the email and returns the confirmation "Payment reminder sent to ACME Corp".